**`MEETING_STATUS_INMEETING` and recording permission**

`MEETING_STATUS_INMEETING` is the Zoom Meeting SDK status indicating that the app is in the meeting. For local recording on Windows, an app must have this status before it checks recording permission. The local-recording guide in the partner-built Zoom plugin, part of Anthropic's knowledge-work-plugins repository, lists the rule as its "Permission timing" pitfall. The guide's permission check is the call below, where `false` means local recording and `0` means the current user.

```cpp
SDKError err = g_recordController->CanStartRecording(false, 0);
```